**How do I migrate an agent from `coordinator` to the newer multiagent type? Do the agent entries need rewriting?**

The entries stay in the form they already have. In Claude Managed Agents (beta), the move is one agent update carrying a complete `multiagent` block. Set `type` to `"multiagent_20261001"`, put the callable agents under `subagents.predefined_agents`, and, if the agent has an advisor model, add `advisor` as enabled with that model. This block covers one subagent and an advisor:

```json
{
  "multiagent": {
    "type": "multiagent_20261001",
    "subagents": {
      "type": "enabled",
      "predefined_agents": [
        { "type": "agent", "id": "agent_01J8XkN5uT3vHpLqRfWdY2" }
      ]
    },
    "advisor": { "type": "enabled", "model": "claude-opus-5-6" }
  }
}
```

Send all of it together in that single update, because it replaces the existing block.